**Three Claude Code usage-limit errors that aren't about an exhausted quota**

`Server is temporarily limiting requests`, `Usage credits required for 1M context`, and `The prompt to confirm went unanswered` are grouped with Claude Code's usage-limit errors but work differently from the rest. The first is a server-side throttle unrelated to your plan quota. The second is an entitlement check rather than an exhausted quota. The third means a consent prompt for usage credits closed unanswered, whether or not a quota was reached. Most other usage-limit errors mean a quota tied to your account or plan has been reached.